**Channels covered by the Adspirer plugin, compared with its tool names**

The Adspirer Ads & Performance Marketing Agent, a plugin on the Claude marketplace (claude.com), is described in its listing as a PPC (pay-per-click), paid social and retail media agent. It offers ad management, optimization and reporting across Google Ads, Meta, TikTok Ads, LinkedIn, Amazon, Bing, Walmart and ChatGPT Ads, plus GA4 and Search Console. The listing sorts the ad platforms by type of advertising:

| Type of advertising | Platforms named |
|---|---|
| Search and shopping | Google Ads, Bing Ads |
| Paid social | Facebook Ads Manager, Instagram, TikTok |
| B2B (business-to-business) lead generation | LinkedIn |
| Retail media | Amazon PPC, Walmart Connect |
| Listed separately | ChatGPT Ads |

Eight of the plugin's tools carry a platform's name: `google_ads`, `meta_ads`, `tiktok_ads`, `linkedin_ads`, `amazon_ads`, `chatgpt_ads`, `google_analytics` and `klaviyo`. The tool names and the table do not match one for one. Bing and Walmart appear among the covered platforms, yet no listed tool is named after either.

Reporting is what lets these channels be compared. The listing says the agent shows these metrics side by side across channels:

- blended ROAS (return on ad spend)
- CPA (cost per acquisition)
- CPC (cost per click)
- CTR (click-through rate)
- conversion rate
- impression share
- ACoS (advertising cost of sales)
- TACoS (total advertising cost of sales)

Google Analytics (GA4), Search Console and Tag Manager are read alongside the ad platforms.